**Where did "Always allow" go for my connector tool?**

*Honestly a bit confused. I'm on my company's Claude Enterprise plan, and for one connector tool the approval prompt only lets me approve in the moment. There's no "Always allow" button. Bug?*

It's expected behavior when your role caps that tool at "Needs approval." With role-based connector permissions on Claude Enterprise, a tool capped at that level shows a personal approval menu in connector settings with only two choices, "Ask" and "Never." When you ask Claude to use the tool in a conversation, the approval prompt appears without an "Always allow" option. The limit comes from your role's connector permissions, which your admin configures.